**The Anthropic SDK for C#: Identity, Platform and License**

The Anthropic SDK for C# is the library through which C# applications access the Claude API. It is published on NuGet under the package name `Anthropic`, and it requires .NET Standard 2.0 or later.

The package name alone does not tell you which library a project contains, because the name has had two uses. As of version 10 and later, `Anthropic` is the official Anthropic SDK for C#. Versions 3.X and below of the same package carried a community-built SDK from tryAGI. That community SDK has since moved to a separate NuGet package, `tryAGI.Anthropic`. The version number is therefore the detail to read when you inspect a project's dependencies:

| NuGet package | Version | What it is |
|---|---|---|
| `Anthropic` | 10 and later | Official Anthropic SDK for C# |
| `Anthropic` | 3.X and below | tryAGI community-built SDK |
| `tryAGI.Anthropic` | not applicable to this distinction | New home of the tryAGI community-built SDK |

Licensing also has a before and an after. The official C# SDK project is licensed under the Apache License, Version 2.0, having changed from the MIT License. Two categories remain under the MIT License: versions released before the change, and third-party contributions merged before the change. A statement that the Anthropic SDK for C# is Apache 2.0 licensed is accurate for the project, but it is complete only when those two MIT exceptions are included.